The enforcement posture in the ip-legal plugin (anthropics/claude-for-legal) is the user's stance toward apparent infringement, chosen during the cold-start interview as Aggressive, Measured or Conservative. It feeds two skills, /infringe and /cd. According to the interview's own wording, "every triage and draft gets run through your posture before the skill concludes," so the choice applies to both infringement triage and cease-and-desist drafts.